**Troubleshooting: schema compilation errors on Claude Opus 5.6 and Claude Sonnet 5.6**

*Symptom.* Requests that ask Claude Opus 5.6 or Claude Sonnet 5.6 for JSON output matching a schema begin to fail. On the Claude API the status is 429 and the error code is `schema_compilation_rate_limit_exceeded`. On Amazon Bedrock and Vertex AI the same condition arrives as a 529.

*Cause.* JSON output schemas have to be compiled, and each organization has a share of time for that work. The error means that the share is used up.

*Why it is easy to misread.* A 529 from the Claude API normally means `overloaded_error`: demand on the API is high or service capacity has been reached, and the standard response is to retry with exponential backoff (progressively longer waits). On Bedrock and Vertex AI, a 529 on a request that carries a schema to one of these two models has a second possible explanation, which is the organization's own compilation usage.

*Fix when many schemas are in use.* Retry later, or cut down the number of different schemas you send. An application that builds a slightly different schema for every request is a candidate for consolidation into a few shared ones.

*Fix when only one schema is in use.* A single schema does not rule this error out. The limit is more likely to be hit, even with one schema, on Amazon Bedrock, on Vertex AI, with HIPAA readiness, or with a customer-managed encryption key. In those setups, lower the rate at which you send requests.